**Our team is on an older MLflow install. MLflow Skills for Claude Code should work with any MLflow version, right?**

No, there is a minimum version. The MLflow Skills plugin requires MLflow 3.8+, so an installation older than 3.8 does not meet the requirement and would need an upgrade first. With MLflow 3.8 or later in place, the plugin lets you instrument, trace, evaluate and improve AI agents directly from Claude Code. It does this work through MLflow's open-source observability and evaluation platform, which is why the MLflow version matters.